After a dependency refresh, a sports-trivia quiz generator pointed its requests at a different Claude model, and every call that asked for a fixed reasoning allowance broke. The Claude API's 400 `invalid_request_error` read:

```text
"thinking.type.enabled" is not supported for this model. Use "thinking.type.adaptive" and "output_config.effort" to control thinking behavior.
```

Setting `thinking.type` to `enabled` requests extended thinking, the deprecated mode that uses `budget_tokens`, and the new model doesn't have it. Extended thinking is supported on `claude-opus-4-6`, `claude-sonnet-4-6`, `claude-opus-4-5-20251101`, `claude-haiku-4-5-20251001` and `claude-mythos-preview`. Adjusting the budget number won't help, because the model lacks the mode itself. The message names the replacement: set `thinking.type` to `adaptive` for adaptive thinking, and control thinking behavior with `output_config.effort`. Migrating means moving the request off `budget_tokens` and onto those two settings.